A customer support lead at a company on Claude Enterprise has built a workspace full of refund rules and reply guidelines. Thirty agents need to consult it daily, but she wants only her two deputies to change what's inside.

Shared classic Claude projects on Team and Enterprise plans offer two permission levels that match this split.

"Can view" suits the agents. They can see the project's contents, knowledge, and instructions, and they can chat within the project, but they cannot edit it.

"Can edit" suits the deputies. It lets them modify project instructions and knowledge and actively contribute to the project. It also lets them add or remove members and update member settings, so the lead should grant it knowing that her deputies can change who has access as well as the content. These levels concern classic projects only, since projects on the new version (beta) can't be shared.